**Q: Can I give Claude both the computer and browser toolsets in one Messages API request? I also have my own custom tool called `browser`, if that matters.**

The two toolsets can be declared together:

```json
"tools": [
  { "type": "computer_toolset_20260801" },
  { "type": "browser_toolset_20260801" }
]
```

Your custom tool is the problem. The Claude API returns `invalid_request_error` when another tool carries a declared toolset's name: `browser` alongside `browser_toolset_20260801`, or `computer` alongside `computer_toolset_20260801`. Rename your tool before adding the browser toolset.

Two entries of the same toolset are rejected as well, so keep one entry per toolset and put its member adjustments in that entry's `configs`.